A solutions architect is drawing a data-flow diagram for a product built on Claude. He has boxes for his company, its client, and Anthropic, and he needs to label what travels along each arrow under Anthropic's no-retention option.

Anthropic's architecture for zero data retention with Enterprise Frontier Safeguards (EFS ZDR) gives the labels. Automated safety systems write safety data to storage in the customer's or the building company's own cloud account, and they read it from there for monitoring. The storage owner, meaning whichever of the two manages that storage, reviews Safety Cases, the potential risks that the monitoring flags.

The arrow to Anthropic carries only two things: safety correspondence and monitoring metadata. Anthropic never receives inputs, outputs, or excerpts. For more detail on how the architecture works, Anthropic points to its security whitepaper.